Some grading passes in Claude Managed Agents, a beta feature, end with a rubric that does not fit the deliverables at all. A developer can cause this by writing an outcome description and a rubric that contradict each other. The session then transitions to `idle`, unlike the `needs_revision` case, where the agent starts a new iteration cycle. On the `span.outcome_evaluation_end` event, a rubric that does not apply to the deliverables is reported with `result` set to `failed`.